The cache-write premium is the extra cost a Claude API request pays when `cache_control` causes its prompt prefix to be stored. That cost is only useful if later requests read the entry. When prompts differ from the beginning each time, for instance when the first 1K tokens vary per request, no reusable prefix exists. Every marked request would pay the premium and get zero reads, so the right setting is to omit `cache_control`.